# Questions and answers: everyday changes in Claude Code 2.1.327

*All answers refer to Claude Code 2.1.327, released November 17, 2026.*

**What is the non-fullscreen terminal renderer called?**
The release named it `classic`, selected with `/tui classic`. The older `/tui default` kept working.

**How do I hand several files to the chat in VS Code?**
Select the files or folders in the Explorer, right-click, and choose "Claude Code: Add to Chat". This menu item arrived in 2.1.327 and @-mentions the selection in the chat. The release also removed unused tools from the VS Code IDE connection: openFile, saveDocument, getOpenEditors and related ones.

**My skill or hook seems to do nothing. Where do I look?**
Open `/status`. It gained a list that reports broken skill, agent, command and output style files, along with hook matchers that never match, keybinding errors, ignored permission settings and a sandbox that is unavailable.

**Why does a value I chose in `/config` have no effect?**
Other settings may override it. Since this release, `/config` shows a note when that happens to a row.

**Does `/install-github-app` change my repository straight away?**
No. A confirmation step was added before the command changes a repository.

**I logged in after a workflow hit a usage limit, and it is still paused. Is that expected?**
Yes, in the terminal. A workflow paused at a usage limit was changed to stay paused after a login. It remains so until the earlier login returns or you type a prompt.